"Token and Scope Troubleshooting" is a use-case guide inside the general skill of the Zoom plugin, a partner-built Claude plugin kept in Anthropic's `anthropics/knowledge-work-plugins` GitHub repository. The plugin helps with planning, building and debugging Zoom integrations. Its file is `partner-built/zoom-plugin/skills/general/use-cases/token-and-scope-troubleshooting.md`. The guide carries the label "Highest-Frequency Pattern" in its title and describes token and scope errors as the most common failure mode across Zoom REST API integrations and SDK backends.